A fintech DPO (data protection officer) who relied on a sweep that ignored GLBA "would ship with an outdated regulator-facing notice and no warning." That risk is the stated reason for a rule about sectoral notices that cannot be found: the failure to locate the notice must be said outright, and the sweep must not quietly fall back to comparing practice with the website policy alone. Claude receives this instruction from the policy-monitor skill of the privacy-legal plugin in Anthropic's claude-for-legal repository.